The Claude API has six HTTP error codes that are not retryable. 400 `invalid_request_error` means the request format or parameters are invalid. 401 `authentication_error` means the API key is invalid or missing. 402 `billing_error` signals a billing or payment problem. 403 `permission_error` means the operation is not allowed for this credential. 404 `not_found_error` covers an unknown endpoint or a model that is not found or not available to the organization. 413 `request_too_large` means the request exceeds size limits.